**Q: Can Claude attach a file to a web form using the browser in the Code tab? And if so, what stops it from picking any file on the machine?**

It can on third-party deployments of Claude Desktop where `builtinBrowserEnabled` is on. Version 19.39161.1 (December 17, 2026) added file uploads to the Code tab's built-in browser, so Claude can place a file from the computer into a web page's upload field.

Don't count on a prompt or on the session's folder as the boundary. In Auto mode, most uploads happen without asking, and that includes files located outside the session's folder. Administrators who want to restrict which files Claude can upload should set `allowedWorkspaceFolders`.